What a food-truck ordering bot needs most is to stay reachable through the lunch rush. It calls Claude Haiku 4.5 on Amazon Bedrock, and its developer inherited a setup tied to a specific geographic region for reasons nobody remembers.

Starting with Claude Sonnet 4.5, Claude Haiku 4.5, and Claude Opus 4.5, Bedrock offers two endpoint types. A global endpoint uses dynamic routing for maximum availability. A regional endpoint guarantees data routing through specific geographic regions and includes a 10 percent premium over the global one. The bot is paying that premium for a guarantee it doesn't use, so a global endpoint suits it better. Before making the change, the developer should confirm whether the code calls `bedrock-mantle` or `bedrock-runtime`, because the implementation depends on which one is in use.